**What does a safely designed refund tool look like?**

*Concrete example, please. Claude Messages API, async tools, and refunds need approval first.*

Define an `issue_refund` tool that takes only the refund's ID. When Claude calls it, the function behind the tool looks up the approval of that refund in your own records. If there's none, the function returns a `tool_result` with `status: "failed"`. Leave `is_error` off that block, because a block can't have both `status` and `is_error`.

The design fits async tools, in which a slow call such as an approval request is answered with `status: "running"` and resolved later. Claude keeps working in the meantime and can call `issue_refund` before the approval has passed, so the lookup in your code is what holds the refund back.